**Is there somewhere to put a changelog when I upload a plugin version?**

*I'd love to record what changed in each release of our Claude Enterprise plugin.*

Yes, add the optional `release_notes` form field to your Create Plugin Version request (`POST /v1/organizations/plugins/{plugin_id}/versions`) in the Claude Plugins API. It holds up to 5,000 characters, is stored with the version, and appears in the version history in claude.ai. With cURL, place it beside the file parts:

```bash
-F 'release_notes=Adds a review checklist for database migrations.'
```

The version object that comes back has a `release_notes` field containing the text as you supplied it. If you sent none, that field is `null`, so any code that reads it should handle the null case.